**A colleague says `/model` in Claude Code only affects the current session, and you press `d` to make it the default. Still the case?**

That described version 2.1.144, but it was later reversed. In 2.1.144, `/model` changed the model for the current session only, and pressing `d` in the model picker set a default for new sessions. Version 2.1.153 flipped the behavior: `/model` saves your selection as the default for new sessions, matching the IDE, and pressing `s` in the picker switches models for the current session only. The `d` action was replaced by `s`, so anyone who customized the `modelPicker:setAsDefault` keybinding was told to rename it to `modelPicker:thisSessionOnly` in keybindings.json.